`desktop_extension_uploaded` is the Compliance API activity type for a desktop extension being uploaded, and `desktop_extension_deleted` is the type for one being deleted. Each covers two cases: a global action by an admin, or an org-scoped action by an org owner. A third type, `desktop_extension_version_uploaded`, is narrower and records the upload of a new version of an existing org-owned desktop extension. The three are listed by `GET /v1/compliance/activities`.